Volunteers at an animal shelter use a tool in which an agent writes adoption profiles. The developer built a panel for review rounds, tested it in an ordinary chat with the agent, and saw nothing appear.

An empty panel is expected there. In Claude Managed Agents (beta, header `managed-agents-2026-04-01`), `span.outcome_evaluation_*` events are emitted only for outcome-oriented sessions. Those are sessions given a `user.define_outcome` event, which sets a target and a rubric for a grader to apply.

With an outcome defined, the event stream carries two useful families. The `agent.*` events, such as messages and tool use, show the agent's progress toward the result and belong in an activity feed. The `span.outcome_evaluation_*` events show how many iteration loops have run and the grader's feedback process, which is what the review panel should display.